A self-hosted Claude Code runner (the process executing cloud sessions on your own hosts) that has gone over 60 seconds without polling shows up in the metric `claude_code_self_hosted_runner_last_poll_age_seconds`. Prometheus can warn about it with this expression, held `for: 2m`:

```
claude_code_self_hosted_runner_last_poll_age_seconds > 60
```

Among the sample alert rules, the one that does this is `ClaudeRunnerPollStale`, labeled with severity `warning`. Adjust the 60 to suit your fleet size and SLOs. Self-hosted environments are a public beta feature for Team and Enterprise plans.